**`/color` in Claude Code**

`/color [color|default]` sets the prompt bar color for the current Claude Code session. The available colors are `red`, `blue`, `green`, `yellow`, `purple`, `orange`, `pink`, and `cyan`. Passing `default` resets the color, and running the command with no argument picks a random one. It also works in non-interactive mode (`-p`). When Remote Control is connected, the color syncs to claude.ai/code.

```
/color purple
```